**Q: A teammate sent me a Maven XML snippet for the Anthropic SDK, but our project moved to Gradle last month. How does it translate?**

Join the three Maven values (group `com.anthropic`, artifact `anthropic-java`, version `3.24.0`) with colons and declare them as an `implementation` dependency:

```groovy
implementation("com.anthropic:anthropic-java:3.24.0")
```

This single line installs the Anthropic Java SDK, the Java library for the Claude API, and it points at the same artifact your teammate's XML does. Projects that call Claude through a cloud platform declare one more artifact beside it, for example `anthropic-java-foundry`, and that extra artifact has to use the same version as `anthropic-java`.